**Q: A containment line from Claude for Manufacturing shows zero quantity but `checked: false`. I read that as still open, not clear. Right?**

Right. In containment plans from the `ncr-writeup` skill, which writes nonconformance reports in Anthropic's Claude for Manufacturing plugin, these two entries mean different things:

```
qty: 0, checked: true
qty: 0, checked: false
```

The first means somebody looked and found no parts. The second means nobody has looked, so the location is neither clear nor contained. The skill's reference calls a location nobody has walked yet the most dangerous entry in a plan. The location `installed_at_customer` is very often the unchecked kind, because the plant's records cannot answer it, and the skill says to write it that way rather than leave it out.